**Giving users a connector in Claude Desktop on 3P**

When an organization wants its users to have a connector in Claude Desktop on third-party (3P), the work falls to the administrator, because users can't add remote MCP servers from the app's settings. The administrator adds the connector as a managed MCP server, then sets up how users sign in to that server, and allows MCP Apps. Together these steps deliver the connector through the managed MCP server route.